You may have to roll back after moving an Amazon Bedrock account to the retention mode `none` for zero data retention (ZDR). For example, a test request to a model can return a `ValidationException` about the retention mode, and the response to that is to set the earlier mode again and contact your Anthropic account team. Rolling back requires knowing the earlier mode, so record it before the change. For the `bedrock-runtime` endpoint, the AWS CLI reads it with this command:

```bash
aws bedrock get-account-data-retention --region us-east-1
```